**The token-minimizing edit instruction for Claude Fable 5.1**

This instruction counters Claude Fable 5.1's greater tendency, compared with Claude Fable 5, to regenerate a whole text file for a small change. The rewritten file is usually identical, but it takes more output tokens and time unless the file is short or mostly changing. Append the text to the system prompt or the first user message, and Claude Fable 5.1 acts like Claude Fable 5 on small and medium changes.

```text
The number of tokens used to edit files is best minimized, all else being equal. Therefore, when it will not affect the end result, try to surgically edit a file rather than rewrite the entire thing.
```